**`/code-review --fix` and `/simplify`**

`/code-review --fix` began applying review findings to the working tree after the review in Claude Code 2.1.152 (May 27, 2026), surfacing reuse, simplification and efficiency suggestions. In that version `/simplify` invoked `/code-review --fix`. The link was short-lived: 2.1.154 (May 28, 2026) changed `/simplify` to a cleanup-only review that applied its fixes.

```
/code-review --fix
```